Back from a long leave, Ingrid opens her terminal and Claude Code exits immediately, telling her to update. She worries that a tool that won't start can't fix itself either.

Her organization has set `requiredMinimumVersion` in its managed settings, a floor below which Claude Code refuses to start. Three commands keep working below that floor so that users can recover:

- `claude update`
- `claude install`
- `claude doctor`

Ingrid should update through her organization's approved method, as the startup message says, and these commands remain available to her while she is blocked.

The same holds in the other direction. If her version were newer than the `requiredMaximumVersion` ceiling, the newest version the organization allows to start, `claude update`, `claude install` and `claude doctor` would keep working there too. Both settings require Claude Code v2.1.163 or later.